**If I remove a tool mid-conversation, can its unfinished call still report back?**

My agent on the Claude Messages API swaps tools using `tool_addition` and `tool_removal` blocks. I'd like slow ones to use async results, but I worry about orphaned calls.

**Answer:** The call stays answerable. After a `tool_removal` block withdraws a tool, its call still accepts late results, which are the `tool_result` blocks sent after an initial one with `status: "running"`. Adding works too: a custom tool defined by a `tool_addition` block can have async calls.

Be careful with the wait tool, the one Claude calls to pause for a result. Any request containing a running result or a late result needs the wait tool available after the last message, and returns a 400 error if it isn't.